To save bandwidth, the developer of an insurance back-office agent sends Claude small screenshots most of the time and larger ones when forms look dense, sometimes squeezed into a square. The agent uses the beta computer toolset, available in the Claude Python and TypeScript SDKs, where a driver subclassing `BetaAbstractComputerToolset20260801` returns the screenshots. That driver should keep one screenshot size for the whole session and give it the display's aspect ratio. Claude's points are pixel positions in the returned screenshots, and the driver converts them using the screenshot and display dimensions.

For a 2560x1440 display, 1280x720 screenshots match the aspect ratio:

```python
SCREENSHOT_SIZE = (1280, 720)  # the size of every full screenshot the driver returns
DISPLAY_SIZE = (2560, 1440)
```

The driver scales every full screenshot to that fixed size itself, since the SDK never resizes images.